**Relinking can't repair a faulty request**

Before asking a customer to link again, compare the refused request with two requirements of Claude Platform OAuth linked billing (beta). Does it name the user profile that the customer actually linked? Does it authenticate as the operator service account of the app used for linking, or with the access token from that connection? If either answer is no, change the request, since a fresh connection leaves the fault in place. The error that calls for this first check gives no explanation of its own: 403 `user_profile_billing_not_authorized`, meaning no connection permits billing the named profile.